Strict tool use is one replacement for forced tool use, which Claude Fable 5.2 rejects. It yields schema-valid JSON when `strict: true` is set and tool choice stays automatic:

```json
"tool_choice": {"type": "auto"}
```

JSON outputs are the other option. Both features fall under structured outputs, which aren't available for Claude Fable 5.2 or Claude Mythos 5.2 in an organization with customer-managed encryption keys. Such an organization omits `strict` and checks the tool input in its own code.